**Q: I'd like to show a dollar estimate before each Claude API call goes out. How do I turn a token count into an input cost, and how many zeros does the multiplier need?**

Multiply the counted input tokens by the model's price for one input token. For `claude-opus-5-6`, input costs $4 per 1M tokens, which is $0.000004 per token. In the Python SDK, with `messages` and `system` holding the content you intend to send:

```python
count_response = client.messages.count_tokens(
    model="claude-opus-5-6",
    messages=messages,
    system=system
)

estimated_input_cost = count_response.input_tokens * 0.000004  # $4/1M tokens
print(f"Estimated input cost: ${estimated_input_cost:.4f}")
```

A count of 50,000 tokens gives $0.2000. This figure covers input only, and the multiplier is specific to `claude-opus-5-6`. For another model, divide its per-1M input price by 1,000,000.